**An alphabetical list without client-side sorting**

An administrator at a property management firm asks for a screen that shows the organization's Claude API user profiles from A to Z. Farah, the front-end developer, has been loading every page into the browser and sorting the combined list herself, since profiles arrive newest first.

The beta endpoint `GET /v1/user_profiles` (List User Profiles) can sort for her through two optional query parameters. `order_by` selects the field: `created_at`, which is the default, or `name`. `order` sets the direction applied to that field: `asc` or `desc`, with `desc` as the default.

```bash
curl "https://api.anthropic.com/v1/user_profiles?order_by=name&order=asc" \
    -H 'anthropic-version: 2026-10-21' \
    -H "Authorization: Bearer $ANTHROPIC_API_KEY"
```

Farah sets both parameters, because `order_by=name` alone keeps the default descending direction. For an oldest-first view, `order=asc` is enough, since `created_at` is already the default field.